# Glossary: deployment terms for Claude Sonnet 5.6 on Amazon Bedrock and Microsoft Foundry

**`bedrock-runtime`.** This Amazon Bedrock endpoint serves the `InvokeModel` and `Converse` APIs. Both reach Claude Sonnet 5.6 through the ID `global.anthropic.claude-sonnet-5-6`.

**`bedrock-mantle`.** This is another Amazon Bedrock endpoint, and it has its own list of supported models. Callers should look for Claude Sonnet 5.6 in that list and move to `bedrock-runtime` when it is absent. Confirm first that the features you depend on, token counting for example, are supported after the move.

**`global` prefix.** The first segment of the Bedrock ID allows AWS to route a request worldwide. Keeping requests inside one geography takes that geography's prefix. Claude Sonnet 5.6 might not take the prefix you use today, so find out which ones it accepts before switching.

**Claude Platform on AWS.** It is listed separately from Amazon Bedrock and uses a different ID: plain `claude-sonnet-5-6`, with no prefix.

**Custom settings.** This is the path for deploying Claude Sonnet 5.6 on Microsoft Foundry, where the model ID is `claude-sonnet-5-6`. You pick a hosting option during deployment.

**Hosting option.** On Microsoft Foundry, this choice determines where prompts are processed. Together with the Bedrock prefix, it is one of two settings to examine when the processing location matters.

**Hosted on Azure.** This is Foundry's default hosting option. It lacks support for some features, and some Azure subscriptions cannot use it.

**Fixed ID.** `claude-sonnet-5-6` has neither a date suffix nor a separate alias. Compare `claude-sonnet-4-20250514`, the Claude Sonnet 4 ID, which ends in a date.